**How do I get the Claude apps gateway's calls to our identity provider to go through the corporate forward proxy?**

You have to opt in. By default the gateway's discovery, JWKS, token and userinfo requests go straight to the identity provider (IdP). On v2.1.227 or later, set this in `gateway.yaml`:

```yaml
oidc:
  use_proxy: true
```

Then set `HTTPS_PROXY` or `HTTP_PROXY` in the gateway's environment to an `http://` proxy URL. The proxy itself must allow `CONNECT` to the IP addresses of the IdP's hosts, along with the gateway's other outbound requests.

Proxying doesn't switch off existing checks: `ca_cert_pem`, the CA certificate trusted for IdP requests, and the SSRF guard both apply on the proxied path. While proxy-only egress is active, IdP requests follow the proxy unless `use_proxy` is `false`.